**A Go client sees `time.Time{}` on a sent event**

That value means the event is still in line behind earlier events in the Claude Managed Agents (beta) session. Other SDKs show the same state as `null`, as `None` (Python, Rust), as `nil` (Ruby), or as `Optional.empty()` (Java). The timestamp fills in once processing finishes. `user.tool_result`, `user.custom_tool_result` and `user.define_outcome` are exceptions, being handled on receipt and echoed already stamped. The field is `ProcessedAt` in Go and C#, `processedAt` in Java and PHP, and `processed_at` otherwise.